**Q: "the bundle holds as many Bundle Domains as it can" — do I have to remove something before I can add my host?**

Not necessarily. That message goes with `domain_limit_exceeded` (status `400`) in the Claude Tag API, which is in beta for Claude Enterprise organizations only. It means the Bundle is at its limit for domain entries, which the message calls Bundle Domains.

You can avoid creating a new entry by adding the host to an existing one. Choose that entry carefully: its action, ports, methods, and paths all need to be the ones you want for the new host. An entry with the right action but different paths isn't a fit. When no existing entry matches on all four, delete an entry first and then add the new one.